A contributor wants to tidy up the code in the Anthropic Sandbox Runtime (srt) that signs AWS requests again inside the proxy. He is worried that a small edit could change the signing output without anyone noticing, and he asks which test guards against that.

In the anthropics/sandbox-runtime repository, that test file is `test/sandbox/aws-sigv4.test.ts`. It pins the proxy's SigV4 re-signer, where SigV4 is short for AWS Signature Version 4. To do so, it uses the fixtures in `test/fixtures/aws-sigv4-suite`, a subset of the official `aws-sig-v4-test-suite` vendored from boto/botocore. The fixtures pair raw HTTP requests with the expected results of signing them, so the reference values come from the official suite. After his edit, `test/sandbox/aws-sigv4.test.ts` is the file he should look to for whether the re-signer still matches those values.